Expect your end customer to be asked to log in after clicking a user profile enrollment link from your Claude-based platform, because the site it opens keeps a session separate from claude.ai and the Claude Console. They need an Anthropic account; lacking one for either product, they can create it at this step. With membership in more than one organization, they then choose the one to link. The site is Anthropic's Verification Portal, at `portal.anthropic.com`.